**Which underscore names in the Python SDK are public**

Browsing autocomplete while building a plant-care reminder app, a developer sees several attributes on SDK objects that start with an underscore. He already logs one of them, and he wonders whether the others are equally fine to build on.

They aren't. In the Anthropic Python SDK, `_request_id` is public despite its `_` prefix. It holds the ID taken from the `request-id` response header, and most methods return an object that has it:

```python
from anthropic import Anthropic

client = Anthropic()

message = client.messages.create(
    max_tokens=1024,
    messages=[{"role": "user", "content": "How often should I water a fern?"}],
    model="claude-opus-5-6",
)
print(message._request_id)
```

Other properties, methods and modules with an `_` prefix are private unless documented otherwise. His logging of `message._request_id` on the top-level response can stay, and the remaining underscore names should be left out of the app unless they are documented as public.